Claude Sonnet 4.6 and Claude Opus 4.6 were the migration targets when Anthropic retired the 1M token context window beta for Claude Sonnet 4.5 and Claude Sonnet 4 on April 30, 2026. Both targets included the 1M context window at standard pricing and required no beta header for it. On the two older Sonnet models, the beta header `context-1m-2025-08-07` had no effect after the retirement, and requests beyond the standard 200k-token window returned an error.